When the Claude API returns a property that is undocumented, a Go program can still get at it by reading the raw JSON as a string. In the Anthropic Go SDK, that text is available on the response struct, for instance the result of `client.Messages.New()`. Single properties are read with `Raw()` through the struct's `JSON` field, and the full response is read with `RawJSON()`.

```go
message, err := client.Messages.New(context.TODO(), params) // anthropic.MessageNewParams
if err != nil {
	panic(err)
}
fmt.Println(message.RawJSON())
```